**`error.type` values listed for the Claude API**

The `type` field inside a Claude API error object names the kind of failure, and each listed value has a usual HTTP status:

| Type | Status |
| --- | --- |
| `invalid_request_error` | 400 |
| `authentication_error` | 401 |
| `billing_error` | 402 |
| `permission_error` | 403 |
| `not_found_error` | 404 |
| `conflict_error` | 409 |
| `request_too_large` | 413 |
| `rate_limit_error` | 429 |
| `api_error` | 500 |
| `timeout_error` | 504 |
| `overloaded_error` | 529 |

Two types can appear under other statuses. `invalid_request_error` might accompany 4XX codes outside this table, and `timeout_error` is also sent with codes besides 504.